A new analyst at an insurance brokerage, Noor, follows the URL her manager posted for getting into the company's Claude organization. Her work email is on an allowed domain, yet she isn't let in. A message tells her that her request was sent to her admin.

The URL is the organization's invite link, which normally adds people automatically on Team and non-SSO Enterprise plans. Noor has hit an exception: the organization has reached its seat limit. In that state, people who use the link aren't added, and their requests wait. An admin can approve Noor's request once a seat is free.

Her brokerage is on a sales-assisted plan, where the seat limit equals the number of seats purchased. The limit is defined differently on self-serve Team plans, and purchased self-serve Enterprise plans have none.